**Calling Update Service Account with curl (Claude API, beta)**

Update Service Account edits a service account, a named non-human identity in an organization. Its curl pattern puts the account ID in the URL, sends a JSON body, and authenticates with a bearer token:

```bash
curl https://api.anthropic.com/v1/organizations/service_accounts/$SERVICE_ACCOUNT_ID \
    -H 'Content-Type: application/json' \
    -H 'anthropic-version: 2026-10-21' \
    -H "Authorization: Bearer $ANTHROPIC_API_KEY" \
    -d '{}'
```

Despite the variable name `ANTHROPIC_API_KEY`, the bearer value has to be an OAuth access token with the `org:admin` scope. An Admin API key is not accepted.